A user who approves an AWS prompt in a browser needs a way to tell that it matches the app that made the request. Claude Desktop on 3P with Amazon Bedrock handles this by displaying a short verification code during in-app AWS sign-in. The code accompanies an OAuth device-authorization flow with the organization's IAM Identity Center OIDC endpoint, in which the system browser loads the AWS access portal. All of this starts when the user clicks the button on the **Sign in with AWS** page.